In a hotel's concierge chat, a one-word greeting from Claude shows up as two bubbles: "Hello" and then "!". The front end opens a new bubble for every streamed event that carries text.

The unit to render is the content block. In a Claude Messages API stream, each block begins with `content_block_start` and ends with `content_block_stop`, and one or more `content_block_delta` events lie between them. The greeting was a single block at `index` 0 that arrived as two deltas:

```sse
event: content_block_start
data: {"type": "content_block_start", "index": 0, "content_block": {"type": "text", "text": ""}}

event: content_block_delta
data: {"type": "content_block_delta", "index": 0, "delta": {"type": "text_delta", "text": "Hello"}}

event: content_block_delta
data: {"type": "content_block_delta", "index": 0, "delta": {"type": "text_delta", "text": "!"}}

event: content_block_stop
data: {"type": "content_block_stop", "index": 0}
```

The fix is to open the bubble when the text block starts, append each `text_delta`, and close the bubble when the block stops.